**Q: If an ownership clause is ambiguous, I assume `ip-clause-review` just picks the likelier reading and moves on?**

No. The `ip-clause-review` skill in Anthropic's claude-for-legal `ip-legal` plugin instructs: "Do not silently decide a subjective allocation question." When it is uncertain whether a clause achieves the intended IP allocation, Claude is told to flag it for attorney review and state the factors cutting both ways. That goes in the "Decision call" field, the last part of the block Claude writes for each IP clause. The other fields are what the clause says in plain English, what's market for that agreement type, side and jurisdiction, a risk level (🔴 Critical, 🟠 High, 🟡 Medium or 🟢 Low), why it matters to the business, and a proposed redline if one is needed.